# How to import and clear logins in Claude's built-in browser

The built-in browser in Claude Desktop keeps its own logins. You can sign in to each site as it comes up, or start with the sites you already use by importing cookies from another browser.

## Check that your browser is supported

| Platform | Import from |
| - | - |
| macOS and Linux (beta) | Chrome, Edge, Brave, Chromium, Firefox |
| Windows | Firefox |

Safari can't be used for import. On Team and Enterprise plans, an owner can turn cookie import off. The option is then hidden, but signing in to sites directly still works.

## Import cookies

1. When the built-in browser opens for the first time, find **Stay signed in to your sites** and select **Import cookies**. If you skipped that prompt, select **Import cookies** in the browser panel's **⋮** menu.
2. Pick the browser to import from.
3. Review the list. All sites begin selected, and banking, email and sign-in providers are labeled and placed first. Clear the ones you don't want.
4. Confirm.

The review in step 3 matters because whatever is signed in here is available to Claude in future Cowork sessions on that computer. Logins persist across sessions until they expire or you clear your browsing data, so be deliberate about sites that handle money or personal information.

## Sign out

Open the **⋮** menu again and select **Clear browsing data**. Afterward you'll have to sign in to your sites again, and the browser in Claude Code may be signed out as well.